**What should the URL look like when my gateway speaks Bedrock's InvokeModel format?**

For a self-hosted Claude Managed Agents server using `format: bedrock-invoke`, set `inference.gateway.url` to the gateway's model route and write `{model}` at the spot where the model ID belongs. Two rules apply: the URL must be `https://`, and it must end in `/invoke`.

```yaml
inference:
  provider: gateway
  gateway:
    url: "https://llm-gateway.example.com/v1/model/{model}/invoke"
    format: bedrock-invoke
    model_map:
      claude-opus-5-6: "us.anthropic.claude-opus-5-6"
```

An `http://` address doesn't meet the requirement. The `model_map` entry gives the ID that your gateway expects for each model an agent can name, and a separate `inference.credentials` block supplies the gateway's key or token.